On his first afternoon setting up Claude for a game studio's repository, Kenji sees every run stop with an OIDC authentication error. His workflow grants permission to read the code and nothing more.

He is using the Claude Code GitHub Action (anthropics/claude-code-action) with its default GitHub App authentication. In that setup the Claude GitHub app requires an OIDC token in order to function, and the workflow must carry the `id-token: write` permission for that. Leaving the permission out is what produces the error.

Kenji adds the missing line to the workflow's `permissions` block:

```yaml
permissions:
  contents: read
  id-token: write # Required for OIDC authentication
```

The requirement applies to the default GitHub App authentication. Someone who prefers not to use the app can provide a `github_token` input to the action instead.